Chat details and the transcript come packaged together when a Claude Enterprise organization pulls one claude.ai conversation through the Compliance API. The top level of the response carries fields such as `id`, `name`, `user` and `updated_at`, and `chat_messages` carries the messages in `created_at` order. All of them come back at once unless the request sets `limit`. A chat that its user deleted in claude.ai returns messages without their content, and a hard-deleted chat can't be retrieved. The endpoint is Get chat messages, `GET /v1/compliance/apps/chats/{chat_id}/messages`, called with a Compliance Access Key that has `read:compliance_user_data`.